**`screenshot` failures: the user message, field by field**

`screenshot`, a member of the Claude API's computer use toolset (`computer_toolset_20260801`), normally returns an image block. If capture fails, the reply is a message with `"role": "user"` whose `content` array holds a `tool_result`. That block echoes the call's ID in `tool_use_id`, carries `"toolset_name": "computer"`, sets `"is_error": true`, and puts explanatory text in its own `content`.

```json
{
  "role": "user",
  "content": [
    {
      "type": "tool_result",
      "tool_use_id": "toolu_01A09q90qw90lq917835lq9",
      "toolset_name": "computer",
      "content": "Error: Failed to capture screenshot. Display may be locked or unavailable.",
      "is_error": true
    }
  ]
}
```